A telecom firm's developer searches the API for an endpoint that kicks off a parallel review of tower lease agreements, and finds none.

No such call exists in Claude Managed Agents (beta). With dynamic workflows enabled (`multiagent: {"type": "multiagent_20261001", "workflows": {"type": "enabled"}}`), the agent writes a program that runs many agents in phases, and it starts that run when its `system` prompt says the task calls for one. This prompt suits a contract-review agent:

```text
You review contracts. When you're asked to review more than a few contracts, start a workflow run that reads them in parallel and combines the findings. Review one or two contracts yourself, without a run.
```

The work is then described in a `user.message`, where a user can also ask for a run. Avoid "always use a workflow run", since every agent in a run uses tokens. Amazon Bedrock takes only the `coordinator` type.